**Q: We're a Java shop. I read that workers emit an `anthropic.environment.work` OpenTelemetry span, so I assumed every Anthropic SDK produces it. Is that right?**

No. The `anthropic.environment.work` span comes from the `ant` CLI and from the Anthropic SDK in three languages: Python, TypeScript, and Go. Java isn't among them. The span represents the handling of one work item in a self-hosted sandbox by the SDK helpers called the environment worker and the work poller. Its span kind is `INTERNAL`, so a trace filter limited to `CLIENT` or `SERVER` spans won't show it. The Claude API doesn't emit this span; it originates on your side, in the CLI or the SDK.